**Q: How do I delete a tunnel with the Anthropic Go SDK? `client.Beta.Tunnels.Delete` won't compile.**

That call fails because the beta Tunnels service in the Anthropic Go SDK (the methods for /v1/tunnels) has no `Delete` method. It has no `Update` method either. What it provides is archiving, through `client.Beta.Tunnels.Archive`.

```go
var body anthropic.BetaTunnelArchiveParams
tunnel, err := client.Beta.Tunnels.Archive(ctx, tunnelID, body)
```

The arguments are a `context.Context`, the tunnel's ID as a string, and an `anthropic.BetaTunnelArchiveParams` value. The request is POST /v1/tunnels/{tunnel_id}/archive, so the HTTP verb is POST and not DELETE. The return values are `*anthropic.BetaTunnel` and an error.